`inferenceBedrockSsoRoleName`, `inferenceBedrockProfile`, `inferenceBedrockAwsDir`, `inferenceBedrockAwsCliPath`, `inferenceAnthropicAwsWorkspaceId` and `inferenceVertexProjectId` carry the "Consent required" label in Claude Desktop on 3P. When a bootstrap server (the server that returns configuration to the app) delivers a value for one of these keys, the value applies only after the user approves it. The exception is a server whose address was set by machine-scoped device management. `trustBootstrapDelivery` overrides this default. Values placed in an MDM profile, the local configuration file or the Enterprise Admin Console take effect without approval.